**Choosing an `ant` release when building the sandbox image**

Someone building the sandbox image for Claude Managed Agents self-hosted sandboxes on Kubernetes does not have to pick a compatible `ant` CLI release by hand. The worker needs 1.32.0 or later, and a release that qualifies is already pinned for the build. Trouble comes from lowering it: set `ANT_VERSION` to something earlier than 1.32.0 and the resulting image's worker will not start. The pin lives in the recipe's Dockerfile, `sandboxes/image/Dockerfile` in the anthropic-cli repository.